**Reading a `service_account_workspace_member_deleted` object**

A Claude API response whose `type` is `"service_account_workspace_member_deleted"` repeats the two IDs that the delete request named: a tagged `svac_...` ID in `service_account_id` and a tagged `wrkspc_...` ID in `workspace_id`. Because removal is idempotent and the implicit default-workspace membership persists through a DELETE, a successful status does not prove that a membership changed. This object is what the beta organization API endpoint Remove Workspace From Service Account returns for `DELETE /v1/organizations/service_accounts/{service_account_id}/workspaces/{workspace_id}`.